The Anthropic apt repository began delivering automatic updates for Claude Desktop on Linux in v1.19367.0 (2026-07-07). New versions of the app arrive with the following command, and they also arrive through unattended upgrades on systems where those are enabled:

```
apt upgrade
```